Four replicas of a booking service sit behind a proxy that an infrastructure administrator configured to send each caller back to the same machine, since only that machine holds the half-finished booking. He is searching for a new value to route on.

He may not need one. His proxy routes by `Mcp-Session-Id`, the Model Context Protocol (MCP) session header that SEP-2567 (created 2026-03-11, Final status) removes. Gateways lose that routing key, but they only needed it because their upstream servers were stateful.

If the upstream is stateless, or migrates to explicit state handles, no sticky routing is needed. A handle is a server-minted identifier such as `basket_id` that travels in the tool arguments, so any replica can read it and serve the state from shared storage. The exception is a gateway that bridges HTTP to stdio with one subprocess per session, which still needs a different correlation key.